**Where a server's question travels, and where the answer goes back**

Priya is writing an MCP client for her team's desktop editor. A server she connects to needs to ask the user something halfway through a tool call, and she can't work out where that question shows up or where her code should put the reply.

This mid-request question is elicitation, the Model Context Protocol feature that lets servers request information from users through the client. In specification version 2026-07-28, the server's `elicitation/create` request arrives inside `InputRequiredResult.inputRequests`. Priya's client collects the user's answer, retries the original request, and places the client result inside `inputResponses` on that retry.

Both elicitation modes share these two locations. Form mode (structured data gathered in the client) and URL mode (the user is sent to an external page) are each delivered in `inputRequests` and answered in `inputResponses`.